A dropdown labelled "run as" is planned for a print shop's proofreading dashboard, so that operators could pick which Claude account each job uses. Behind it, the backend posts its identity provider's JWT to `POST /v1/oauth/token` and would fill in whichever account ID was selected.

Workload Identity Federation (WIF) does not let the caller choose this way. The federation rule named in `federation_rule_id` determines which service account the minted token acts as. The optional `service_account_id` field has no power to redirect it: when sent, it must be the `svac_...` ID of that rule's own target account.

For a rule with one enabled workspace, the body can omit the field:

```json
{
  "grant_type": "urn:ietf:params:oauth:grant-type:jwt-bearer",
  "assertion": "<OIDC JWT>",
  "federation_rule_id": "fdrl_...",
  "organization_id": "<UUID>"
}
```

The token then acts as the target service account of the rule in `federation_rule_id`.